**I copied `10` from our Python worker config into the TypeScript one. What's the right way to write a ten-second memory sync, with deletes only logged, for self-hosted Claude Managed Agents?**

The units differ per SDK: Python counts seconds, TypeScript counts milliseconds and Go takes a duration. These `EnvironmentWorker` settings are equivalent, each syncing memory stores every 10 seconds and logging would-be deletes without performing them.

Python:

```python
worker = EnvironmentWorker(
    client,
    environment_id=environment_id,
    environment_key=environment_key,
    workdir="/workspace",
    memory_sync_interval=10,
    memory_sync_deletions="log_only",
)
```

TypeScript:

```typescript
const worker = new EnvironmentWorker({
  client,
  environmentId,
  environmentKey,
  workdir: "/workspace",
  memorySyncIntervalMs: 10_000,
  memorySyncDeletions: "log_only",
});
```

Go, alongside your other option fields:

```go
environments.EnvironmentWorkerOptions{
	MemorySyncInterval:  10 * time.Second,
	MemorySyncDeletions: environments.MemorySyncDeletionsLogOnly,
}
```

Ten seconds sits between the 5-second minimum and the 15-second default.